**Retrieving files the assistant created through tool use**

Files produced by the assistant's tool use have their own paths in Anthropic's Compliance API, under `generated-files` rather than the `files` path used for files referenced in chat messages. To download the binary content, a caller requests `GET /v1/compliance/apps/chats/generated-files/{claude_gen_file_id}/content`. Dropping the `/content` suffix gives `GET /v1/compliance/apps/chats/generated-files/{claude_gen_file_id}`, which returns metadata. The endpoint names call these Claude-generated files.